**Q: What credential should I provision before writing code that reads flagged messages? Claude Platform, Safety Cases API.**

Provision an access token for flagged messages. On Claude Platform, it has to meet two conditions:

1. The token has the `flagged_messages:read` scope.
2. The user or service account that it belongs to has the admin role.

If a request to read a flagged message returns 403, verify both conditions, since having the scope doesn't cover the role.

A Developer API key isn't a substitute. Message reads sent with one return a 404 error, which is easy to mistake for a missing message. When every read on Claude Platform returns 404, confirm that you're sending the access token for flagged messages.